# "It stopped before pulling anything"

A newly hired compliance counsel at a logistics firm asked for today's regulatory update and got no digest, only a message asking him to name a regulator.

This is the designed behavior of the reg-feed-watcher skill in the regulatory-legal plugin of Anthropic's claude-for-legal repository. The skill pulls feeds for each regulator on a watchlist. With an empty watchlist it has nothing to query, so it instructs Claude to stop and say: "The watchlist in your configuration is empty. I can't pull feeds without knowing which regulators to watch."

He has two ways to fix it, and either way he must add at least one regulator. He can rerun the setup interview:

```
/regulatory-legal:cold-start-interview --redo
```

Or he can edit the plugin's configuration file by hand at `~/.claude/plugins/config/claude-for-legal/regulatory-legal/CLAUDE.md`.